**Q: For a Zoom Contact Center project with the Zoom plugin for Claude, I only need the `contact-center` skill, right?**

No. The `contact-center` skill is the primary one, but the plugin's Contact Center Integration use case lists four needed skills, each with its own role:

- `contact-center` is marked as primary.
- `zoom-apps-sdk` is for Contact Center apps in the Zoom client.
- `zoom-rest-api` is for Contact Center API automation.
- `zoom-oauth` is for authorization patterns.

A question about an app running inside the Zoom client therefore touches `zoom-apps-sdk`, API automation touches `zoom-rest-api`, and authorization touches `zoom-oauth`. The Zoom plugin is partner-built and is published in the GitHub repository anthropics/knowledge-work-plugins.